**Decision guide: does Ory Corp's Lumen plugin match your setup?**

Developers browsing the Claude plugin marketplace for code search will find Lumen, which is made by Ory Corp. These questions compare a developer's needs with what the Lumen listing claims.

*Do you want to search code by meaning?* The listing presents Lumen as precise local semantic code search via MCP. Semantic search matches on what code means. If that is the kind of lookup you want Claude to have, Lumen is aimed at it.

*Should the search run locally?* According to the listing, Lumen works locally and involves no cloud.

*Are you avoiding npm?* The listing also rules out npm, the JavaScript package manager. Its exact words are "no cloud, no npm."

*Will you use Ollama or LM Studio?* These are the two tools the listing names for producing Lumen's embeddings, the numeric vectors that capture the meaning of code. Either one fills that role.

*Do you care how the index is built?* Lumen builds its index of a codebase through Go AST parsing, where AST means abstract syntax tree, a tree-shaped model of the structure of source code.

*How should Claude reach the search?* Lumen makes vector search, which finds the embeddings nearest to a query, available to Claude through an MCP server. MCP is the Model Context Protocol, and an MCP server is a program that offers tools to a model.

Lumen's description fits a developer who wants local search by meaning, will embed with Ollama or LM Studio, and wants Claude connected over MCP.